**One connector app for claude.ai and Claude Desktop on 3P**

**M365 MCP Server for Claude** is the connector app behind both the Microsoft 365 connector in claude.ai and the remote Microsoft 365 connector for Claude Desktop on 3P. When an administrator approves the write scopes tenant-wide for either product, every remote connector user in that tenant gains write actions. Two routes approve every permission the connector requests, write scopes included: **Grant admin consent for {your organization}** on the app's **Permissions** page, and the admin consent link:

```text
https://login.microsoftonline.com/YOUR_TENANT_ID/adminconsent?client_id=07c030f6-5743-41b7-ba00-0a6e85f37c17
```